A team may want Claude Code to act whenever someone opens a PR, or may want a cron schedule for Claude kept right next to its workflow configuration. Both needs point to the CI pipeline as the place for Claude to run. Among Claude Code's scheduling options, the one that runs there, and the best match for repo events and for schedules stored with workflow config, is GitHub Actions.